**Three languages on one team: does each Anthropic SDK stream?**

*We have a PHP site, a TypeScript service, and some Python workers, and all of them call Claude. I heard PHP means writing my own SSE handling, and that Python streaming always blocks.*

Both claims are wrong. Anthropic's PHP SDK streams Messages API responses through its `createStream()` method. The Python SDK supports synchronous streams and asynchronous streams, so your workers can use whichever style suits them. Python and TypeScript each give you more than one way to stream, and each SDK's own documentation describes its options in detail. Underneath, streaming means the API sends the response incrementally as server-sent events (SSE).